**What `claude plugin marketplace remove` deletes**

`claude plugin marketplace remove` in Claude Code does more than edit a settings file when it removes a marketplace from the last scope that declares it. A scope is the settings file holding the declaration: `user`, `project`, or `local`. At that point Claude Code deletes the marketplace's cache and uninstalls every plugin you installed from it. Those plugins' saved options, secrets and data are deleted as well, where Claude Code can delete them. If all you want is a refresh that keeps the plugins, use the update command:

```bash
claude plugin marketplace update your-marketplace
```